**Plugin relevance in Claude Code**

An organization that runs its own plugin marketplace can have Claude Code recommend a plugin when it fits the work at hand. The mechanism is called plugin relevance. A plugin's entry in `marketplace.json` gains a `relevance` block, and that block defines signals: patterns that Claude Code tests against the current session. The working directory, the files Claude has read and the commands Claude has run can all serve as signals.

Two people share the setup. The marketplace operator writes the `relevance` entries in `marketplace.json`. An administrator then allowlists that marketplace in managed settings. The second step cannot be skipped, because in the terminal a user sees no suggestions from a marketplace until it has been allowlisted.

When a signal matches and the user doesn't already have the plugin installed, Claude Code surfaces the recommendation. While Claude is responding, a spinner tip appears below the spinner and contains the `/plugin install` command. The plugin is also pinned to the top of the list in the `/plugin` Discover tab. Claude Code stops at the suggestion and does not install the plugin automatically.

All of the matching runs locally on the user's machine, and it adds no network traffic. Claude Code does not report which signals matched, or what values they matched on, to Anthropic or to the marketplace operator. An operator who publishes a signal for a command name therefore gets no report from Claude Code when a user's session triggers it.